**Aren't logging and data sharing one toggle for Claude on Google Cloud? They both seem to go through `setPublisherModelConfig`.**

They use the same kind of request, but they are separate settings on Claude Models on Google Cloud (Google managed). Request-response logging records your prompts and completions without giving Google or Anthropic access to them. Data sharing, which Claude Opus 5.6 requires unless the project is approved for zero data retention, gives Anthropic access to your prompts to that model and its responses.

The `updateMask` field keeps a change to one from overwriting the other. When you change logging, set `updateMask` to `loggingConfig` in the `setPublisherModelConfig` request, and data sharing stays on. When you turn on data sharing, the value is `dataSharingEnabledProvider`.